Some organizations want one team to try Claude before anyone else has access. In Claude Enterprise, the admin meets that objective by granting surfaces, meaning places to use Claude such as Claude Cowork, only to that team at first. Everyone else holds off until the rollout objective signals that it is time to expand, and what the first team's experience teaches informs how the wider deployment is done. The name for this pattern is "pilot, then widen."